# Self-test: the Claude lineup around Claude Opus 5.6

## Questions

1. Which of Claude Fable 5.2, Opus 5.6, Sonnet 5.6 and Haiku 5.5 has the largest context window?
2. Rank the four by input and output price per million tokens.
3. A request omits the effort parameter, which steers thinking. Which model behaves differently on the Claude API?
4. Which two models have the later reliable knowledge cutoff?
5. What does it cost to write 2M tokens to the Claude Opus 5.6 prompt cache and read them once?
6. Does a "fast" rating fix the response time?

## Answers

1. None does. All four have 1M tokens of context and 128K of max output.
2. Fable 5.2 ($8/$40), Opus 5.6 ($4/$20), Sonnet 5.6 ($2/$10), then Haiku 5.5 (from $0.10/$0.50).
3. Claude Fable 5.2, whose default is `high`; the other three use `medium`. Adaptive thinking, in which the model chooses how much to think, is always on for Fable 5.2, Opus 5.6 and Sonnet 5.6, whereas Haiku 5.5 is marked only as adaptive.
4. Opus 5.6 and Sonnet 5.6, at October 2026. Fable 5.2 and Haiku 5.5 stop at June 2026.
5. The writes total $10 with the 5-minute cache ($5 per million) or $16 with the 1-hour cache ($8 per million). Reading adds $0.40 at $0.20 per million, which is 5% of this model's base input price.
6. No. The ratings compare models: moderate for Fable 5.2 and Opus 5.6, fast for Sonnet 5.6, fastest for Haiku 5.5. Prompt length, output length and thinking effort determine actual latency.